**Python: how do I store an API key in a Claude Tag Bundle? Is the `Bearer` prefix added for me?**

Write the prefix yourself: the header's `value` must be complete, including any scheme such as `Bearer`. With the Claude Tag API (beta, Claude Enterprise organizations only), a `bearer` credential holds a key or token sent in an HTTP header. Pass the Bundle's `capp_` ID first:

```python
import os
import anthropic

client = anthropic.Anthropic()
secret = os.environ["BILLING_API_KEY"]

credential = client.beta.organization.claude_tag.bundles.credentials.create(
    "capp_011CZkZjLP1cWxj5EtMmdgbq",
    display_name="Billing API",
    allowed_hosts=["billing.example.com"],
    auth={
        "type": "bearer",
        "headers": [{"name": "Authorization", "value": f"Bearer {secret}"}],
    },
)
print(credential.id)
```

The Enterprise Admin API key in `ANTHROPIC_API_KEY` needs the `write:claude_tag` scope for this call.